Troubleshooting blocked calls to Claude Platform on AWS starts with asking whether the account or the caller is at fault. If the response is a 403 `permission_error` and the message cites `sts:GetWebIdentityToken` or `sts:TagGetWebIdentityToken`, the principal's IAM permissions are missing that action, even if its `aws-external-anthropic` actions are in place. If every request instead ends in a federation error, the AWS account skipped a one-time step that Amazon Bedrock never asked for. That step is to enable outbound web identity federation.